**Q: Thinking is on, and I send a plain user message rather than a tool result. Claude Haiku 4.5 loses cached messages, Claude Haiku 5.5 doesn't. Why?**

A: The two handle earlier thinking blocks differently. Claude Haiku 5.5 preserves thinking blocks by default, as do Claude Opus 4.5 and later Opus models, Claude Sonnet 4.6 and later Sonnet models, and every Claude Fable and Claude Mythos model. On those, passing non-tool results to a request with thinking keeps the messages cache valid. Claude Haiku 4.5 isn't in that group, so all previously cached thinking blocks are stripped from context, and the messages that follow them are removed from the cache. On either kind of model, the tools and system caches remain valid.